Undocumented internals of the Anthropic Python SDK can change without a major release. The versioning policy of the `anthropic` package lets a minor version make backward-incompatible changes to library internals that are technically public but not intended or documented for external use. Code that imports or calls such internals can therefore break on a minor upgrade. This is one of three exceptions to the SemVer (Semantic Versioning) conventions that the package generally follows.